`"inference_geo": "us"` in a `model` override pins a Claude Managed Agents session's model requests (beta) to US inference. The override replaces `model` in full, so the model `id`, here `claude-opus-5-6`, has to be stated again. This Python example prints the value that the response echoes.

```python
session = client.beta.sessions.create(
    agent={
        "type": "agent_with_overrides",
        "id": agent.id,
        "model": {"id": "claude-opus-5-6", "inference_geo": "us"},
    },
    environment_id=environment.id,
)
print(session.agent.model.inference_geo)
```